A monitoring engineer built a dashboard panel that counts paused agent sandboxes by looking for a replica count of zero. It worked on one cluster, but a second cluster shows no paused sandboxes even though many pods are gone.

The two clusters likely run `cma-dispatcher` at different Kubernetes Agent Sandbox API versions. The dispatcher gives each CMA session a Sandbox and suspends it when the worker exits and the session has not ended. The field it uses depends on the version:

| API version | Field | Suspended | Running |
|---|---|---|---|
| `v1beta1` | `spec.operatingMode` | `Suspended` | `Running` |
| `v1alpha1` | `spec.replicas` | `0` | `1` |

His panel follows the `v1alpha1` convention. For a dispatcher on `v1beta1`, it should count Sandboxes whose `spec.operatingMode` is `Suspended`.